**Design note: retiring environments and threads in a Claude Managed Agents cleanup job**

*Context.* A team runs multiagent sessions on Claude Managed Agents (beta) and is moving to a new environment. An environment is the resource that sessions reference, and a thread is the event stream of one subagent within a multiagent session. A cleanup job must block new sessions on the old environment while letting current ones finish.

*Decision: archive the old environment.* ArchiveEnvironment has the behavior required:

```
POST /v1/environments/{environment_id}/archive
```

After this call the environment is read-only, existing sessions carry on, and a new session cannot point to it. The step is permanent, with no way to unarchive. The job therefore runs it last, after the replacement has been made with `POST /v1/environments` and inspected with `GET /v1/environments/{environment_id}`. Corrections to the replacement go through `POST /v1/environments/{environment_id}`, and `GET /v1/environments` supplies the inventory that the job works from.

*Deletion for throwaway environments.* Test environments that the team no longer wants are removed with DeleteEnvironment:

```
DELETE /v1/environments/{environment_id}
```

This endpoint returns status 204, so the job's success check accepts that code.

*Threads.* Subagent threads have an archive call of their own, ArchiveThread, which is scoped to the owning session:

```
POST /v1/sessions/{session_id}/threads/{thread_id}/archive
```

In the Python and TypeScript SDKs, the three cleanup operations are `client.beta.environments.archive`, `client.beta.environments.delete` and `client.beta.sessions.threads.archive`.